Beatriz builds a news briefing tool on the Claude Messages API and lets it search the web. For a weekly report she wants the number of searches, so she looks through the attributes of each request's trace record for the count that she sees in responses. It isn't there.

A Messages request's OpenTelemetry spans, such as `anthropic.messages.create`, don't have the response's server tool usage counts, including `web_search_requests`. A server tool is one that the API runs within the request, and the Claude API reports it differently: it emits a tool span for each use.

Those tool spans are children of the API's `anthropic.messages.create` span. A tool span's name is a fixed name, a space, and the tool name. Beatriz gets her weekly figure by counting the tool spans for the search tool instead of summing an attribute.